**I tightened the permission policy on one of my worker agents, but I launch everything through a coordinator. Will new coordinator sessions pick up the change automatically?**

They won't until you update the coordinator too. A `coordinator` is the multiagent type available in Claude Managed Agents on Amazon Bedrock (beta), and it holds a list of agents. After you change a listed agent's policy, for example to `{"type": "always_ask"}` so that calls wait for approval, the coordinator has to be updated to name that agent's new version. Before that update, the change doesn't reach the coordinator's new sessions.

In the coordinator update, send the complete agent list and preserve the `version` on the other entries. Coordinator sessions that already exist need to be archived and started anew.